**When I register a CA certificate with the Claude API's Tunnels API, do I say which tunnel it's for in the JSON body? I can't find a field for that.**

The tunnel is identified in the URL rather than the body. Create Tunnel Certificate, `POST /v1/tunnels/{tunnel_id}/certificates`, takes `tunnel_id` as a path parameter. It is a string holding the ID of the tunnel, in the form `tnl_...`. With the ID in a shell variable, the URL looks like this:

```
https://api.anthropic.com/v1/tunnels/$TUNNEL_ID/certificates
```

The body carries `ca_certificate_pem`, the certificate itself. Because the Tunnels API is in research preview, send the `anthropic-beta: mcp-tunnels-2026-06-22` header too, and be aware that the API may change without a deprecation period.